**Why one setting doesn't decide connector access on Claude Enterprise**

Before an Enterprise member whose role is "Custom" can call a tool on a connector (an app or service the organization has linked to Claude), four checks happen in sequence. Claude starts with what each custom role grants for that tool: "Always allow," "Always ask," or "Blocked." It then merges the grants from every role the member holds, compares the outcome with the organization-wide tool policy, and finally honors the member's personal choice. These ordered checks make up connector access evaluation on Claude Enterprise plans.